The error log of a trivia night app lit up at the end of November 2026 with failures from two unrelated features. Question generation calls `claude-sonnet-4-5`. Live answer judging calls `claude-opus-4-8` with `speed: "fast"`. Nobody had deployed anything.

Two Claude API changes dated November 30, 2026 explain both. Claude Sonnet 4.5 (`claude-sonnet-4-5-20250929` and `claude-sonnet-4-5`) was retired, so all requests to it on the Claude API return an error. The recommended upgrade was Claude Sonnet 5.5. That date was for the Claude API, and Model deprecations lists the dates for other platforms.

Fast mode, the option requested with `speed: "fast"`, was also removed for Claude Opus 4.8, so those requests return an error. Claude Opus 4.8 itself remained available. The judging feature can drop `speed`, or migrate to Claude Opus 5.5 and keep it.